A GitHub Actions workflow that triggers on pushes to `main`, runs `ant apply --yes .` to sync Claude API resources, and pushes the lockfile back faces three hazards. There may be nothing to commit, which `git diff --quiet claude-lock.json && exit 0` handles. The branch may have advanced while the apply ran, so after `git commit -am "Update claude-lock.json [skip ci]"` the step runs `git pull --rebase` ahead of `git push`, which would otherwise be rejected. Finally, the push could start the workflow again, which the trigger avoids with `paths-ignore: [claude-lock.json]`.